Amara, a grant officer at a nonprofit, once received slides that turned out to be pictures: she could not fix a misspelled donor name or move a box. For her next board presentation she wants a file her colleague can correct, plus a version to attach to an email.

Brightdeck, a Claude marketplace plugin for making presentations, offers two export formats. A deck can be exported and downloaded as PowerPoint (.pptx) or as PDF. Its listing describes the export as "fully editable shapes and text, not flat images," where a flat image means a slide saved as a single picture whose parts cannot be changed.

Amara can download the .pptx for her colleague, who can retype the name or shift a shape, and download the PDF for the board email.